An architecture firm deletes idle sessions in Claude Desktop on 3P after 60 days, but its three partners revisit old projects and want to keep their history. The office administrator, Leila, had been reminding them to reopen every session periodically, which nobody does.

The way to exempt particular people is to give their configuration the maximum period on all three retention keys. Set `chatSessionRetentionDays` (chats), `taskSessionRetentionDays` (tasks) and `codeSessionRetentionDays` (Code sessions) to 3650 days each. Raising only one leaves the other kinds of session on the shorter schedule.

All three keys accept 1 to 3,650, date from version 1.52386.0 and apply only in third-party mode. Before Claude Desktop 19.28495.0, the task key is named `coworkSessionRetentionDays`; later versions read both names. Separately, Claude Code's `cleanupPeriodDays` setting can still delete Code conversations sooner.